**Q: An app is asking me to link my Claude organization so that Anthropic bills us for usage. I'm brand new to this. What do I need, and can anyone on the team click approve?**

This is linked billing, a beta feature, and it has two requirements. Your Claude Console organization must be billed directly by Anthropic, and the person who approves the connection must hold the Admin or Billing role. If you have neither role, pass the request to someone who does.

No Claude account or Claude Console organization yet? You can create both for free during the linking flow. Add credits before the app starts making requests, since linked usage is billed to your organization.